**`tool_result` blocks: count, position and grouping**

`tool_result` blocks return tool output to Claude after a Claude API response containing `tool_use` blocks. Three properties define the correct shape. Count: there is one `tool_result` for each `tool_use` block. Position: a `tool_result` is the first content block, ahead of any text. Grouping: all of them sit in a single user message. Grouping also affects later behavior, since a history with one result per turn is the likely reason for sequential tool calls where parallel ones would be better.